Escalation rate records how often support tickets have to be passed to higher tiers of support. It might be a useful success criterion whether tickets are routed by Claude or by a method with no language model, because lower rates often indicate more accurate initial routing. Strive for a rate below 20 percent. Best-in-class systems achieve 10 percent or less.